**A status line with progress updates only**

A status line that reports what an agent is doing needs progress updates and no reasoning text. In the Claude Messages API, the `display` value `"summarized"` (no beta header) is a poor fit: summary text fills reasoning blocks and progress update blocks alike, with nothing to tell them apart. The beta value `"updates"` keeps summary text in the progress update blocks and leaves reasoning blocks empty. Send the beta header `thinking-display-updates-2026-08-18` along with:

```json
"thinking": {
  "type": "adaptive",
  "display": "updates"
}
```